Roofing crews use a job scheduling assistant on Claude Fable 5.2. A five-day outlook is only useful once a job site has been chosen, so the developer wants the `get_forecast` tool to appear at that moment and not earlier.

Mid-conversation tool changes (beta) can add it by reference, meaning the block names the tool without defining it. That works only if the tool is already declared in `tools[]`, with `"defer_loading": True` since it starts hidden. In Python:

```python
tools = [
    {"name": "get_forecast", "description": "Get 5-day forecast",
     "input_schema": {"type": "object", "properties": {"city": {"type": "string"}}},
     "defer_loading": True},
]
```

When the site is picked, the app appends this to `messages[]`:

```python
{"role": "system", "content": [
    {"type": "tool_addition", "tool": {"type": "tool_reference", "name": "get_forecast"}},
]}
```

Either beta header, `inline-tools-2026-09-15` or `mid-conversation-tool-changes-2026-07-01`, supports references; Bedrock Mantle and Vertex offer only the latter. The cached prefix survives the addition.